A finance team that wants signed contracts turned into revenue recognition data, with odd deals caught before anything hits the general ledger, can do this in Claude Cowork. Claude takes the ASC 606 fields from each executed contract, fills the team's rev-rec (revenue recognition) intake sheet, and marks the exceptions. Claude Academy teaches this workflow as a finance use case under the name "Contract to ledger extraction."